A finance manager formatting a blank forecast wants statement titles, year labels and totals to be easy to tell apart at a glance, but he doesn't know which exact shades to pick.

The default palette of the 3-statement-model skill, from Anthropic's anthropics/financial-services repository, assigns one blue fill to each of these roles:

- Section headers, meaning the Income Statement, Balance Sheet and Cash Flow titles, get dark blue `#1F4E79` fill with white bold font.
- Column headers such as FY2024A or FY2025E get light blue `#D9E1F2` fill with black bold font.
- Check rows and key totals get medium blue `#BDD7EE` fill with black bold font.

Those are the three blues of the scheme. They apply by default, unless the user asks for something different or the template brings its own color scheme, which Claude then follows.